**A cheap experiment before adding more formatting rules**

*Claude's replies in my app are full of headings and nested bullets. Before I write yet another rule, is there something simpler to try?*

Look at how your prompt is written. Its formatting might influence the formatting Claude produces, so a prompt built from headings, bold labels and bulleted lists may be nudging the output the same way. Removing Markdown from the prompt can reduce the Markdown in the response.

Suppose your prompt contains this:

```text
## Rules
- **Be friendly**
- **Answer billing questions**
```

Try rewriting it as ordinary sentences:

```text
Be friendly, and answer the customer's billing questions.
```

The general idea is to match the prompt's style to the output you want. It's an influence and not a guarantee, so compare results.